**Worked example: choosing the best description for an Agent Skill**

An author wants a CSV analysis skill, built on the Agent Skills standard, to trigger reliably. She has 20 eval queries, each labeled as one that should or should not trigger the skill. Tuning the `description` against all 20 would risk overfitting, meaning wording that works for those phrasings and fails on new ones. She splits them into a train set of 12 (about 60%), which she uses to find failures and guide edits, and a validation set of 8 (about 40%), which only checks whether the edits generalize.

In each iteration she evaluates the current description on both sets, identifies the failures in the train set, and revises the description. Only train failures inform her edits. When she prompts an LLM for a rewrite, she leaves the validation results out of that prompt too. The loop repeats until every train query passes or meaningful improvement stops.

Her illustrative results:

| Iteration | Train passed | Validation passed |
|---|---|---|
| 1 | 7/12 | 4/8 |
| 2 | 9/12 | 6/8 |
| 3 | 10/12 | 7/8 |
| 4 | 11/12 | 6/8 |
| 5 | 12/12 | 6/8 |

The loop ends at iteration 5, where all train queries pass. She still selects iteration 3, because the best iteration is chosen by validation pass rate, the fraction of validation queries that passed. Iteration 3 scored 7/8, while the later versions fit the train set more closely and scored lower on validation.

Five iterations are usually enough. Had the numbers stayed flat, she would have inspected the queries, which might be too easy, too hard or poorly labeled, since the description is not always the cause.